**Does memory sync while a self-hosted session is idle?**

*Once the agent stops calling tools and the session goes idle, does my SDK worker keep the memory folder current?*

Only in the upload direction. In Claude Managed Agents (beta), an SDK worker, meaning `EnvironmentWorker` in Python, TypeScript or Go, immediately uploads changed memory files when a self-hosted session goes idle. At that moment it downloads nothing and deletes nothing.

After that upload, no further syncing happens without tool calls, because tool calls are what prompt the worker to check its sync interval. If no more calls come, the next one is the final sync, which runs when the session ends or stays idle for the worker's idle limit.